# Decision guide: running restock when a connection is missing

The restock skill in Anthropic's Small Business plugin works out what to reorder and drafts the purchase order. It names connectors, which are links to outside tools, but calls them "the tested paths, not a wall." Its instructions to Claude cover three kinds of gap.

**Is the only data a sales export and a stock count?**
Use the fallback path. A sales CSV together with a count, even one done on a clipboard, is legitimate and fully supported. The owner receives the same velocity figures, stockout dates, reorder sizing, purchase order and vendor email. What differs is the books entry, which is produced as an import file.

**Does the owner prefer Notion or Canva, and is it connected?**
If it is, the plan goes there. A Notion page is created through the connector in a named destination and never overwrites anything. A Canva Doc is created through the Canva connector as a fresh design for each run, with the date in its name and tables converted to lists. If it is not connected, Claude is to deliver the visual artifact (an HTML page) and explain why. Owners whose preference is docx or md get the same content as a DOCX or markdown file.

**Does the owner want a tool that is unconnected or unlisted?**
Offer `build-connector`. It looks in the connector directory first and, failing that, connects through Zapier. It never hand-builds against a raw API. After the connection exists, restock treats the tool as one more optional connector, and the usual approval gates still apply to it.